**Q: Our study puts no limits on what participants eat, drink or do. My understanding is that we keep the lifestyle heading anyway and mark it not applicable. Have I got that right?**

You have, provided there are also no household-contact considerations or other applicable content. Section 5.3 Lifestyle Considerations of the NIH-FDA Phase 2/3 clinical trial protocol template, found in the clinical-trial-protocol skill of Anthropic's anthropics/healthcare repository, is filled in if applicable and otherwise noted as not applicable. Where it applies, it describes lifestyle and diet restrictions during any part of the study. The template's examples are food and drink restrictions, timing of meals relative to dosing, intake of caffeine, alcohol or tobacco, and limits on activity. It also covers considerations for household contacts.